**Fix it or kill it? I have one Agent Skill whose scores slipped, one for a process we shut down, and one that's failed through every revision.**

Update the first and deprecate the other two. Declining evaluation scores call for an update, and so does a change in the workflow the Skill supports. Before you promote that new version, the full evaluation suite has to pass. Deprecation is the right move when the workflow has been retired, which covers your second Skill. It also applies when evaluations consistently fail or failures persist across updates, which describes the third. If the first Skill keeps failing after its updates, it moves into the deprecation group too.